**Q: Cloned anthropic-sdk-typescript. Setup commands? And where does the build land?**

Two `pnpm` commands, run in this order, prepare the Anthropic SDK for TypeScript repository for development:

```sh
$ pnpm install
$ pnpm build
```

According to the repository's CONTRIBUTING.md, running them installs all the required dependencies and builds the output files to the `dist/` directory. Look in `dist/` for the built result. `pnpm` is the package manager that the repository uses, and while others may work, they are not officially supported for development.